A tighter feedback loop during workflow creation was the goal of an idea n8n was still exploring when its Claude customer case study was written. Experienced users build automations piece by piece, so the team considered generating one node or one subgraph at a time and letting users steer along the way. This would differ from the then-current AI Workflow Builder, n8n's Claude-powered chat tool, which showed the finished workflow only once it was complete.